**Continuing after a summary: the simple path**

When a Messages API conversation reaches its token threshold, threshold compaction (in beta, behind the `compact-2026-01-12` header) writes a summary of the older context and returns it as a `compaction` content block. An application then has two ways forward. It can carry on from the summary alone, or it can keep recent turns word for word and place them after the summary. The first needs almost no extra code.

Consider a tutoring app built on the Python SDK and `claude-opus-5-6`:

```python
client = anthropic.Anthropic()
history: list[dict] = []

def ask(text: str) -> str:
    history.append({"role": "user", "content": text})
    response = client.beta.messages.create(
        betas=["compact-2026-01-12"],
        model="claude-opus-5-6",
        max_tokens=16000,
        messages=history,
        context_management={
            "edits": [
                {
                    "type": "compact_20260112",
                    "trigger": {"type": "input_tokens", "value": 100000},
                }
            ]
        },
    )
    history.append({"role": "assistant", "content": response.content})
    return next((b.text for b in response.content if b.type == "text"), "")
```

Nothing in this function looks for a summary. Because the entire `response.content` is stored as the assistant message, any `compaction` block rides along into the next request automatically. The function extracts text only for display; storing just that text in `history` would leave the block behind.

Two settings deserve attention. The `trigger` tells the API to compact once input reaches 100,000 tokens. The value of 16000 for `max_tokens` matches Anthropic's examples and is generous for a reason: that limit applies to the summary as well as to the reply, so it has to leave space for a long one.